**Making the Claude button bigger: which value do I edit?**

*The CSS for the Claude OAuth button has `0.875rem` twice. Do I change both?*

Edit only the standalone `font-size` line. In the CSS for the Claude Platform OAuth (beta) sign-in and Linked billing buttons, the size written inside the `font` shorthand stays untouched:

```css
font: 500 0.875rem/1.4286 ui-sans-serif, system-ui, -apple-system, "Segoe UI",
  Roboto, "Helvetica Neue", Arial, sans-serif; /* leave as is */
font-size: 0.875rem; /* change this */
```

That one edit is enough because the dimensions that scale are expressed as `calc(Nem / 14)`, with N being the pixel size when the text is 14 pixels. For instance, `min-height: calc(40em / 14)` gives 40 pixels at 14-pixel text, and `gap: calc(10em / 14)` gives 10 pixels. Both follow the font size you set.